**Q: I had Claude schedule a one-off job for Monday morning in Claude Code Desktop. It ran, and now it has vanished from my list. Did the app remove it?**

It may only be hidden from view. When a local one-time task that has already run isn't showing on the **Scheduled tasks** page, click the sort icon above the list and select **Include completed**. You reach that page from the **Code** tab by clicking **Scheduled** in the sidebar, or **Routines** if your app shows the earlier name. Once the task is in the list, click it to open its detail page, where the run's row in **History** leads to the session it started.